The role removal test is run separately for each role in a Keycloak realm that serves a self-hosted Claude Managed Agents deployment. Take only that role off the test agent's user, have the agent call a tool that needs it, and look for `did not accept` in the session's deployment log. Then restore the role and confirm that the call works. Among the realm's test changes, this is the only one that can't stop any agent.